# Should you skip Claude Tag's gateway connection check?

The **Connect a gateway** dialog in Claude Tag's **Federated agent access** tests that a gateway refuses a token whose subject isn't your organization and accepts one for your **Control subject**. The dialog lets you bypass this check, but only some situations justify it.

**Find the cause first.** "The check didn't pass" is the single message for all failed checks, so it can't tell you which test request failed. A failure on a new address leaves nothing registered.

Begin with whether Claude can reach the gateway over HTTPS from the internet. That requires a publicly resolving host, a valid TLS certificate, and a gateway that isn't behind a VPN.

**Then decide.**

| What you found | Decision |
| :- | :- |
| The gateway isn't reachable from the internet yet | Skipping is allowed |
| The gateway can't accept a **Control subject** token yet | Skipping is allowed |
| The gateway answered 2xx to the token whose subject isn't your organization | Don't skip. The subject check is missing or wrong; fix it first |
| The gateway might accept tokens for an outside subject | Don't skip. Fix the gateway before connecting |

Skipping doesn't loosen the address rules: the console won't register a private address even without the check.

**To skip**, select the **Skip the check** option, fill in **Reason for skipping**, and click **Connect without the check**. When the gateway is ready for testing, remove it and connect it again, which runs the check.